To get a prototype working, the developer of an e-commerce review summarizer used a wildcard in its access rule. Now he notices that the cart service and the image resizer could reach the Claude API too, although only the summarizer needs it.

His Workload Identity Federation rule has `subject_prefix` set to `spiffe://prod.example.com/*`, which matches every workload in the SPIFFE trust domain. A federation rule's `match` block should be the narrowest that fits the use case. Giving the full SPIFFE ID, the workload's identity URI, without a trailing `*` pins the rule to a single workload:

```json
{
  "subject_prefix": "spiffe://prod.example.com/ns/reviews/sa/summarizer",
  "audience": "https://api.anthropic.com"
}
```

A looser prefix such as `spiffe://prod.example.com/ns/reviews/*` is appropriate only if all workloads registered under that path should map to the same Anthropic service account.